# How to plan a tool-using application on the Anthropic C# SDK

Tool features entered the Anthropic C# SDK across several 2026 releases, some of them as betas. These steps produce a minimum SDK version for a .NET application in which Claude calls tools and returns formatted results.

1. **Settle the output format first.** Version 12.3.0 (2026-01-29) added Structured Outputs to the Messages API support in the SDK. It also moved the message format, which is now sent in `output_config` and no longer in `output_format`. Write new code around `output_config`.

2. **Decide whether to use the tool runner.** It arrived as a beta in 12.16.0 (2026-04-16). That release also added `claude-opus-4-7`, token budgets and `user_profiles`, so an application that pairs the runner with Claude Opus 4.7 gets both from one upgrade.

3. **Note the beta tools you want.** The advisor tool was added in beta in 12.14.0 (2026-04-09). The memory tool, also a beta, followed in 12.18.0 (2026-05-05).

4. **Check the code execution tool version.** Support for `code_execution_20260120` came in 12.30.0 (2026-06-18). The digits in the tool's name are not the SDK release date, so an SDK release from January does not include it.

5. **Take the highest version.** An application with Structured Outputs, the tool runner and the advisor tool needs 12.16.0. Adding the memory tool moves the minimum to 12.18.0, and adding `code_execution_20260120` moves it to 12.30.0.

6. **Record what was beta.** The tool runner, the advisor tool and the memory tool were each released as betas, which is useful to note in the project's dependency documentation.